**`(text) removed` or `inserted` in a user turn**

`messages[i] (user) content[j] (text) removed`, or the same line ending in `inserted`, is how the diff script `prefix_diff.py` marks the inject-then-strip reminder bug between two Claude API requests. A per-turn text block went into a user turn and disappeared on the next request, or was added after the fact. Preserved thinking, which checks the history before replayed `thinking` blocks, reports `reminder_stripped`, `history_block_stripped` or `block_inserted`, with kind `blocks_removed` or `blocks_inserted`. Check first for regex strips of reminder tags.